**Mailtrap MCP server: statistics and log tools**

`get-sending-stats`, `list-email-logs` and `get-email-log-message` are three tools included in the Mailtrap MCP (Model Context Protocol) server, which appears as a plugin in the Claude marketplace on claude.com. They cover sending statistics and email logs on Mailtrap, an email testing and delivery platform. The first concerns the statistics, and the other two concern the logs.